# Measuring what an eval run costs

The `eval-audit-and-sweep` skill is a Claude Code skill from Anthropic's "Picking the Right Model" workshop, kept in the anthropics/cwc-workshops repository. Its audit checklist, `audit.md`, is applied to an LLM evaluation before that eval is swept across models and settings. Each configuration being compared in a sweep is called an arm.

The checklist starts from the view that pass rate alone rarely answers the user's real question, which is usually "what is the best quality I can get for a given cost or latency?" Claude is therefore told to confirm that per-trial metrics describe the model under test rather than the test rig, and that the report sets pass rate, cost per success and latency side by side for each arm.

Cost begins with token counts. Input and output tokens, plus cache-read and cache-write tokens where the API exposes them, should be recorded per trial from the usage block of the API response. Estimates based on string length are routinely wrong by enough to reverse a cost comparison.

Those counts are then priced at the relevant per-token rates, including any separate rates for cached input, reasoning or thinking tokens, or tool use. A flat assumed rate is not acceptable. When the grader is an LLM, its cost is kept apart from the cost of the system under test so that it does not dampen the relative differences between arms.

Prompt caching adds one more check. If any arm benefits from it, the eval should record cache-read tokens per trial and report a cache-hit rate per arm. An arm running on a warm cache gets different pricing and latency from one running cold, so part of the gap in cost and time-to-first-token comes from run order or cache configuration. Claude flags comparisons whose hit rates differ materially.